The org-planning skill, part of the human-resources plugin in Anthropic's knowledge-work-plugins repository, gives team size its own row in the healthy org benchmarks. It regards 5-9 people as a healthy team. The skill attaches a warning to each extreme: a team of fewer than 4 people is "lonely", and a team of more than 12 is "hard to manage".